You have a Messages API request and want AWS to authenticate and bill it through Amazon Bedrock. Of Bedrock's two endpoints, `bedrock-runtime` is the one that hosts `InvokeModel` and `Converse`. Messages API calls go elsewhere, to the path below:

```
/anthropic/v1/messages
```

That path belongs to Claude in Amazon Bedrock, and the endpoint that serves it is `bedrock-mantle`.